**Q:** Checklist, please. A user got a presentation from the `pptx` Agent Skill through my Go backend and now types "Add a fourth slide". What must request number two contain?

**A:** With the Anthropic Go SDK, four things: the same `Skills` slice, the same code execution tool, the history (original user message, `response.ToParam()`, new user message), and the earlier container id in `OfContainers.ID`.

```go
next := anthropic.MessageNewParams{
    Model:     "claude-opus-5-6",
    MaxTokens: 16000,
    Container: anthropic.MessageCreateParamsContainerUnion{
        OfContainers: &anthropic.ContainerParams{Skills: skills},
    },
    Tools: []anthropic.ToolUnionParam{
        {OfCodeExecutionTool20260521: &anthropic.CodeExecutionTool20260521Param{}},
    },
    Messages: []anthropic.MessageParam{
        anthropic.NewUserMessage(anthropic.NewTextBlock("Create a 3-slide presentation on X")),
        response.ToParam(),
        anthropic.NewUserMessage(anthropic.NewTextBlock("Add a fourth slide")),
    },
}
if response.Container.ID != "" {
    next.Container.OfContainers.ID = anthropic.String(response.Container.ID)
}
```

The guard is there because the ID is `""` when the first response has no container. Send `next` with the non-beta `client.Messages.New`.